A potter keeps more than one space in Orla, one for her studio and one for home. This month she only wants Claude's help sorting the studio's spending, and she asks how to point the connection at that part of her books.

She decides the reach while connecting Orla to Claude. On the consent screen, the user ticks which spaces the connection may see, so she ticks the studio space and leaves the home space unticked. The same screen shows the two hosts that were actually verified: where the request came from, and where her browser will be sent. She can read both hosts there as she makes her choice. The Orla connector for Claude then works with the space she selected, for reading and light bookkeeping.